The Enterprise Frontier Safeguards terms do not replace the **Platform Zero Data Retention terms** on Claude Platform. A vendor whose customers apply to Anthropic for zero data retention (ZDR) still needs an admin who is permitted to accept the latter to do so in the Verification Portal, after traffic has been separated by workspace (a vendor using only a model with a later date from Anthropic is exempt from that ordering). Should the Platform Zero Data Retention terms not show in the portal, the vendor asks its account team.